**I caught a `ResultError`. What happened, and how do I get details?**

*My agent run in the Claude Agent SDK for Python died with this exception. Do I have to parse the message string?*

String parsing isn't needed. `ResultError` is raised when the Claude Code CLI reported a terminal error result and exited. The same result is also yielded to your loop as the final `ResultMessage`. The exception itself carries structured fields: `subtype`, `terminal_reason`, `api_error_status`, `result` and `errors`.

```python
from claude_agent_sdk import query, ResultError

try:
    async for message in query(prompt="Hello"):
        pass
except ResultError as e:
    print(f"Run failed: {e.subtype=} {e.terminal_reason=} {e.api_error_status=}")
    print(e.result or e.errors)
```